`Part of the response never arrived and no response was produced. Try again.` and `The response stream was malformed and no response was produced. Try again.` are Claude Code messages for a stream that broke early. They apply when a dropped, duplicated or damaged stream event arrives after Claude has completed only its thinking, before any text or tool call. Claude Code first re-issues the request, and it ends the turn with one of these messages when the re-issued streams break the same way.